**Q: What does the Corporate Legal plugin cover? Just diligence?**

Diligence is one of four areas. The Corporate Legal plugin for Claude Cowork does the following:

- runs M&A diligence at scale, with tabular review in which findings are cited
- builds disclosure schedules and closing checklists
- drafts board consents and minutes in your house format
- tracks entity compliance deadlines across jurisdictions

It belongs to a set of twelve practice-area plugins for legal teams. For a corporate group, that means the plugin you add to review a data room also helps with the closing paperwork, the board documents, and the ongoing entity deadlines.